**A `hillclimb` search that kept nothing**

The Claude API skill's `hillclimb` command can finish without adopting any change. Anthropic's second tau2-bench retail search started from Claude Sonnet 5 at default effort with prompt caching on, scoring 79.5% at $0.062 USD per task. Its floor, the minimum acceptable pass rate, was 78.9% (45 of 57). Effort at `low`, two prompt edits, and both together each scored 77.2% and saved 10% to 14%, missing the floor and the search's 15% cost gate.